# How to roll out a Claude Tag configuration change

This procedure is for an organization admin who manages Claude Tag, the product that runs Claude sessions in Slack threads, and for teammates whose threads are already open.

**1. Choose the scope.** Claude Tag connectors give sessions reach into your own systems. Apply the access to a single channel, to one workspace, or to all of Slack, and do so either directly or through a bundle. Everyone in a covered channel gets the same capability, while a channel outside the scope does not gain it, so an identical request may achieve less there.

**2. Identify the kind of change.** Running threads treat two groups of settings differently.

| What changed | Effect on a thread that is already running |
| :- | :- |
| Skills, plugins, custom instructions | None; the thread keeps the set it locked in at the start |
| Connectors, domain rules | Applies, because these are enforced on each request |

**3. For a new connector, prompt open threads by name.** The connector works mid-thread, but Claude won't tell anyone it has appeared. Someone has to reply in the thread, name the service, and ask Claude to use it.

**4. For skills, plugins, or custom instructions, open a new thread.** Further replies in an old thread continue with the original set.

**5. When in doubt, start fresh.** A new thread picks up changes of every kind, so beginning a new top-level thread is the recommended step after any configuration change.